A pharmacy chain's engineer sizes storage for a new audit table. Her refill-reminder assistant makes a large number of Claude API calls, and she assumes Anthropic will report one audit entry for every safety check run on that traffic.

She can plan for far fewer rows. Access Transparency, which records human access to an organization's covered content in the Compliance API Activity Feed, writes `anthropic_access` events only when a person at Anthropic views that content. Anthropic's automated safety systems and classifiers keep processing her traffic as part of normal operation, and those runs produce no `anthropic_access` event. One appears only if a human reviewer later looks at the content.

Her table should therefore treat each `anthropic_access` row as a human view. Automated processing can still initiate a different event type, `cmek_preserve`, when content is preserved.